# Three levels of abstraction in the Anthropic Python SDK

A Python program can work with the Claude API at three levels, all through the same client.

**Level one: typed methods.** Most code lives here. Nested request parameters are `TypedDict` types, and each response is a Pydantic model with helpers for conversion: `message.to_json()` returns a JSON string, while `message.to_dict()` returns a dictionary. These types drive auto-complete and inline documentation in an editor. In VS Code, type errors appear once `python.analysis.typeCheckingMode` is set to `basic`, which helps surface bugs sooner.

**Level two: typed methods with the HTTP response exposed.** Two properties serve this level. `.with_raw_response` gives access to headers or other metadata. `.with_streaming_response`, used as a context manager, lets the program stream the response body itself; it is distinct from the feature that streams Claude's output as events. With `.with_streaming_response`, the body is read only when the program calls a method for it. `.read()`, `.text()`, and `.json()` fetch everything at once, and `.parse()` builds the object that the typed method would return. Async code awaits each of them.

**Level three: requests outside the documented API.** The typing targets the documented API, yet the library remains usable for undocumented endpoints, parameters, or response properties. For an endpoint, call an HTTP verb on the client, such as `client.get` or `client.post`:

```python
import httpx2

response = client.post(
    "/foo",
    cast_to=httpx2.Response,
    body={"my_param": True},
)

print(response.json())
```

Client options such as retries continue to apply to these requests.